**A friend's company runs CMEK and Claude Code ZDR side by side on Claude Enterprise, so I figured our Claude Platform workspace could do the same with Legacy ZDR. Can it?**

It can't, because the rule differs by product. On Claude Enterprise, an organization can use customer-managed encryption keys (CMEK) together with Claude Code zero data retention (ZDR), which matches what your friend described. On Claude Platform, CMEK and legacy zero data retention (Legacy ZDR) can't share a workspace.

Claude Platform gives you two other routes. You can switch a workspace to Standard data retention (30 days) and attach the key there, while your other workspaces keep Legacy ZDR. You can also attach the key to a workspace that uses Enterprise Frontier Safeguards (EFS), which is ZDR and is in beta. Once a key is attached, retention can't be turned off for that workspace.